Editors at a newsletter often pick one of the agent's suggested headline styles and add a remark such as "shorter, please". The developer has been storing those remarks in a side table.

The built-in `AskUserQuestion` tool in the Claude Agent SDK for Python, which asks users clarifying questions during execution, already has a place for them. Its `annotations` field holds per-question annotations from the user, keyed by question text. Each value can carry `preview`, the selected option's preview content, and `notes`, free-text notes on the selection. The field appears in both the tool's input and its output. A separate optional input, `metadata`, carries analytics metadata such as `{"source": "remember"}` and is not displayed to the user.

```python
for question, note in (result.get("annotations") or {}).items():
    print(question, note.get("notes"), note.get("preview"))
```